**What makes an MCP proposal move fastest**

Two qualities speed a proposed change to the Model Context Protocol (MCP) through review: backing from a Working Group and an evident link to the MCP roadmap. An author earns both early by working out which roadmap priority area covers the idea and discussing it with the Working Group concerned. An idea about caching, for example, fits the transport priority area and would go to the Transports Working Group. The group's support then accompanies the submission, which is called a Specification Enhancement Proposal (SEP).